**The child-thread limit and workflow runs**

The child-thread limit is a session limit in Claude Managed Agents (beta), and it doesn't apply to the threads of a workflow run. A workflow run executes a program that an agent writes to run many agents, and the server creates session threads for those agents as needed. These threads are exempt from the child-thread limit. Runs have limits of their own, such as 64 threads working at once, a number that the API doesn't guarantee.